**Q: Timestamp format on webhook endpoints in the Anthropic Terraform provider?**

The format is RFC 3339, and the values are Strings. In the `anthropic_beta_organization_webhooks` data source of the Anthropic Terraform provider (`anthropics/anthropic`, in public beta), each entry in the `items` list has two read-only timestamps. `created_at` records when the webhook endpoint was created, and `updated_at` records when the endpoint was last changed. Both use RFC 3339 format.

`created_at` is also the field that the data source's optional `order` argument sorts by. That argument takes "asc" or "desc" and defaults to `desc`, newest first.